# Triage guide: the API rejected a request that carries `fallbacks`

Use these checks when a Claude API request fails outright after you add `fallbacks`, the field for server-side fallback (beta), which retries a safety classifier refusal on another model.

**1. Look at the beta header.** Two betas accept the field: `server-side-fallback-2026-07-01` and `server-side-fallback-2026-06-01`. Any other `server-side-fallback` beta returns a 400 error. The `2026-06-01` beta is stricter. It takes lists but answers `"default"` with a 400 error, and it does the same when the fallback model doesn't support the request's `thinking`, effort, or task budget. Set the whole field on the entry to fix that. An unsupported request-level `speed: "fast"` is harmless on both betas, which run at standard speed.

**2. Look at where the field was sent.** Batch processing doesn't accept it. Token counting doesn't either, so count once per model ID. A fallback credit token can't share a request with `fallbacks`, although both betas are fallback credit betas and a refusal still has the token fields. If the error comes from the SDK, check for client-side fallback middleware and switch to a client with none.

**3. Test the request against each listed model.** Validation covers every named model before the first attempt starts, so a problem with the last entry blocks the whole request. After settings resolve, the request has to work as a direct request to each model. Schemas can behave differently: the API may accept one that it can't enforce on a fallback model, run nothing on that model or later entries, and return the refusal.

**4. Read each entry's `thinking`.** The type `between_tools` isn't allowed on an entry. If a Claude Sonnet 5.5 request uses it and falls back to Claude Sonnet 5, that attempt gets `thinking: {"type": "disabled"}` and produces no thinking text.